The parameters `temperature`, `top_p`, and `top_k` are not accepted by Claude Sonnet 5 on the Claude API: a request that sets any one of them returns a 400 error. No earlier Sonnet-class model had this constraint. When migrating to Claude Sonnet 5, delete these parameters from requests, and guide tone and variety with instructions in the system prompt instead.

```text
temperature
top_p
top_k
```